# Lab exercise: prove that an agent can authenticate as itself

**Goal.** Confirm that a `wag` credential works. This credential type belongs to workload authorization grants, a beta feature of Claude Managed Agents in which Anthropic signs a grant for an agent and exchanges it for an MCP server access token.

**Starting point.** The credential exists in a vault, its issuer URL is registered with the authorization server, and a session references the vault.

**Think first.** The create call succeeded, so why test further? The MCP server isn't contacted when a credential is created. The validation endpoint for OAuth credentials offers no shortcut, as `wag` credentials aren't supported there. A live session is the test.

**Procedure.**

1. Write a message that requires one of the server's tools and send it to the session.
2. If the call waits for approval, confirm it.
3. Read the session's events and match them against the table.
4. Where the server has logs or a dashboard, verify that the call is listed under the expected agent.

| Observation | Meaning |
| --- | --- |
| `agent.mcp_tool_result` containing tool output | The setup works |
| `session.error`, type `mcp_authentication_failed_error` | The grant or token was refused while connecting |
| `session.error`, type `mcp_connection_failed_error` | The token endpoint was unavailable while connecting |
| `agent.mcp_tool_result` with `is_error` set | A failure during the tool call, which is how a token problem appears at that stage |

The error flag is spelled `isError` in Java and PHP and `IsError` in C# and Go.

**Pitfall.** A reply from the agent is not a pass. After a connection-time failure the turn goes on, minus that server's tools, so judge the result from the events.